**Does `--strict-mcp-config` in Claude Code wipe out MCP servers I define inline in an agent passed with `--agents`?**

Not since Claude Code 2.1.153. That release changed `--strict-mcp-config` so that it stopped stripping inline `mcpServers` from agent definitions that you pass explicitly, whether through the `--agents` flag or through the SDK's `agents` option. Before 2.1.153, those inline entries were removed.

The same release also made blocking visible: when a subagent's MCP server is blocked, Claude Code surfaces a warning you can see.